**One call that enforces prefix binding on every account**

Q: We share a Python script across teams with old and new Claude API accounts. How do I write the Claude Sonnet 5.5 request so that edited history is treated the same for everyone?

A: Use the beta Messages endpoint and request strict prefix binding explicitly. Prefix binding ties a Claude Sonnet 5.5 thinking block to the system prompt, `tools` array and earlier messages that produced it. Accounts created on or after August 31, 2026 enforce it by default with a 400, while older ones must opt in. This call opts in, so a replayed block with a changed prefix is rejected on any account:

```python
response = client.beta.messages.create(
    model="claude-sonnet-5-5",
    max_tokens=16000,
    thinking={
        "type": "adaptive",
        "display": "summarized",
        "block_binding": {"prefix_mismatch_behavior": "error"},
    },
    output_config={"effort": "xhigh"},
    tools=tools,
    betas=["thinking-binding-controls-2026-08-01"],
    messages=messages,
)
```